**Briefing: checking a need against the Zoho Analytics Cloud listing**

A team that wants an AI assistant to work with its business data can compare its need with what the Zoho Analytics Cloud listing in the Claude marketplace says about the Zoho Analytics MCP connector. Three parts of the listing are useful for that comparison.

**What the connector can reach.** The listing names four things that the connector can access:

1. reports
2. dashboards
3. tables
4. data across connected data sources

A team whose questions concern a dashboard or a table is asking about items on this list. A team interested in underlying data should note the listing's wording, which refers to data sources that are connected.

**What it can do, and on what condition.** Access is one claim and action is another. The listing states that the connector can query, analyze and manage data and analytics resources, provided that it has the required permissions. A plan that depends on any of those three actions therefore also depends on those permissions.

**Which tools it lists.** The listing's "Tools" heading gives four names: `ZohoMCP_executeTool`, `ZohoMCP_getFeatures`, `ZohoMCP_getSchema` and `ZohoMCP_listTools`. Two of them have `get` after the shared `ZohoMCP_` prefix, one has `list` and one has `execute`.

All three parts report the listing's own description of the connector. The listing's "Add to Claude" link opens in a new tab.